# `AWS_REGION` and `~/.aws` config with Claude Code on Amazon Bedrock

`AWS_REGION` is the environment variable that gives Claude Code an AWS region when it runs through Amazon Bedrock. Version 2.1.172 (June 10, 2026) changed what happened when the variable wasn't set: Claude Code read the region from the `~/.aws` config files instead. That order matched the precedence used by the AWS SDK. The `/status` command showed where the region came from.